**Handling every overloaded response from the Claude API**

Catching the SDK class for 529 isn't enough to see all `overloaded_error` responses. That label can also come with a 503, which the SDKs sort as a general 5xx, since HTTP status and error code drive the classification. Code that wants to act on the label itself should read the error's `type`, spelled `type()` in Java, `getType()` in PHP, `Type()` in Go, `Type` in C# and `error_type()` in Rust.

```ruby
begin
  # Claude API call
rescue Anthropic::Errors::APIStatusError => e
  puts "overloaded" if e.type == :overloaded_error
end
```